At a local history museum, a digital archivist runs several agents over one collection: one dates photographs, another identifies places and a third drafts captions. Each keeps learning things that the others could use, and he wants one place where all those findings accumulate.

A blackboard architecture is the design for this, according to Anthropic's "Building Effective AI Agents" guide, which lists it among the variations of collaborative multi-agent systems. All agents can read from and write to a central, shared knowledge repository, and that repository acts as their collective memory. Access runs both ways for every agent, so each one can contribute findings and draw on what the others have recorded. The dating agent would write its estimate to the repository, where the place and caption agents could read it.